Members' personal plugins, the files inside them, and members' connector requests (in beta) can be read through Claude's Admin API by a key whose scope name mentions only organization data. The same goes for the organization's plugins, plugin marketplaces, and connectors (also in beta). Expect the responses to identify people: they hold user IDs, and in some cases names and email addresses. The Compliance Access Key scope behind this access is `read:compliance_org_data`.